**We were a multi-cloud shop in mid-2024. Which Claude releases from that May and June covered all three places we could call Claude from?**

Two of them named the Claude API, Amazon Bedrock, and Vertex AI together.

The first came on May 30, 2024, when tool use left beta across all three platforms and no longer needed a beta header. The second followed on June 20, 2024, when the Claude Sonnet 3.5 model became available across the same three.

One was a feature graduating from beta and the other was a model launch, about three weeks apart. For a team spread over Anthropic's own Claude API, Amazon Bedrock, and Vertex AI, both changes applied on each of those platforms.